Greta's team keeps a private repository on Azure DevOps. Claude has been fixing the failing checks on her pull request all afternoon, yet a teammate's remark about an unclear variable name sits unaddressed, and he asks why it was ignored.

Greta started this work with Claude Code's `/ship` command. After its review, `/ship` begins a watch, in which Claude keeps checking the pull request from her session and works on failing checks, merge conflicts, reviewers' comments, and its review findings. On bitbucket.org and Azure DevOps, though, Claude can skip teammates' comments, which explains the untouched remark.

Because this repository is private, Greta can allow teammates' comments so that Claude doesn't skip them. The same option exists for private repositories on bitbucket.org. Both hosts need Claude Code v2.1.348 or later for `/ship`.